"Memory and dreaming for self-learning agents" was a session at Code w/ Claude 2026. Its subject was Claude Managed Agents, and specifically how two things, memory and dreaming, turn those agents into self-learning systems. Dreaming, as the session's description presents it, is a process that works on an agent's memory between sessions. The session was recorded, and its page on claude.com offers the recording to watch.